# Code review: a `CLAUDE.md` for a repository that Claude Tag works in

A team that tags Claude in from Slack (Claude Tag) proposed this file at the repository root:

```markdown
# Conventions
- Handlers live in src/handlers.
- Every pull request must carry the "reviewed" label.
- Someone other than the requester must approve Claude's pull requests.
- Use our standard query pattern when searching Datadog.
- Tests need a database client.
```

**On the file layout line:** Keep it. Conventions for one repository belong in `CLAUDE.md`. Anyone with repo write access can maintain the file, and it reaches any session working in this repo, from any channel.

**On the label and approval lines:** Both say "must", and this file can't enforce that. `CLAUDE.md` is guidance, whereas a required status check is a gate. A mandatory label, a mandatory check, or an approval from someone other than the person who asked Claude for the change should be a repository rule. Moving these lines into a memory note or a skill wouldn't enforce them either.

**On the Datadog line:** Correct use of a tool across the organization isn't specific to this repo. It fits a skill in the organization's plugin marketplace, which reaches every workspace and channel it's added to. An organization Owner adds the skill, but you can have Claude propose the change after a query succeeds:

```text
@Claude that worked. Open a PR to the skills repo so this query pattern is part of the Datadog skill.
```

**On the database client line:** Write out the install commands. Sessions run in a sandbox with a standard set of preinstalled tools, so extras such as a database client or language runtime need their commands in `CLAUDE.md`. Claude runs them when its work needs them.